Monitoring for a recruiting tool raises an alert only when an agent run halts. Last week a calendar token was revoked, no alert fired, and interview shortlists went out with no available time slots.

This matches how Claude Managed Agents treats a bad credential from a vault, its credential store. Credentials are not validated until session runtime. An invalid one surfaces as an authentication or downstream error during the session. The error is emitted, but it does not block the session from continuing, so a run can reach its end without the calendar data.

The developer should watch what the session emits and alert on authentication and downstream errors, instead of treating an uninterrupted run as proof of success. The repair itself is an in-place update: secret values on a credential can be changed, so the new token replaces the revoked one without archiving.